A field position read off a page image is in pixels, while positions from structure extraction are in PDF coordinates. Reconciling the two on a non-fillable form takes one ratio per axis. The horizontal value becomes `pdf_x = image_x * (pdf_width / image_width)`, and the vertical value becomes `pdf_y = image_y * (pdf_height / image_height)`. With the example page sizes 612 by 792 for the PDF and 1700 by 2200 for the image, the x ratio would be 612 / 1700. This conversion is mandatory for visually estimated fields in the Hybrid Approach of FORMS.md, in the anthropics/skills pdf skill.